An Enterprise organization that wants per-group Claude Code configurations first needs groups, and there are two ways to get them. Groups held in its identity provider can arrive through SCIM. Alternatively, the organization creates them itself in the admin console. These are the groups on which group-based Claude Code settings operate, each receiving its own server-managed settings in place of one organization-wide configuration.